A DevOps contractor setting up Claude Code for an online retailer wants fewer moving parts. She proposes letting every machine sign up straight with Anthropic and leaving the company's traffic gateway to carry only session traffic.

With the self-hosted Agent Proxy, the better choice is to keep self-hosted runners registering through the proxy wherever possible, which is the default for a runner that has the proxy's address. A runner that registers directly needs direct access to the Anthropic API. While that access is open, sessions can reach the Anthropic API without the proxy, so the proxy can't be relied on to limit where sessions send data. Sessions on such a runner also hold tokens that work without the proxy.

Direct registration is for cases that need it, such as stripping the `Authorization` header. If the retailer blocks GitHub hosts, more GitHub access can stay open on directly registered runners.